A support technician gets a ticket: after an administrator changed policy in the middle of the workday, the company's own plugin was refused its tool name in an open Claude Code session, although policy still turns it on.

The cause is timing in the sec-default mod. An organization's plugin that the engine leaves in the `user` tier, among a person's plugins, keeps its name at `tool.register` only because its recorded id matches managed `enabledPlugins`. The mod hears a plugin's id at that plugin's admission.

A load that folds again, as a policy change mid-session can cause, may seat the mod afresh while other plugins stay seated. After such a load, the organization's own plugin is refused its name until the session restarts. The technician's fix is to have the user restart the session.